After an outage takes down all self-hosted Claude Managed Agents servers, scheduled deployments don't catch up on everything they missed. The most recent missed run is the sole candidate to start, and it must be under an hour late to do so. To see which runs were passed over, search the server's log for `skipped a deployment's scheduled runs`.